**Letter to a new teammate: why one shared budget number is the wrong plan**

You proposed giving every Claude Opus 5.6 agent we run a `task_budget` of 20,000 tokens. A task budget is the beta Messages API setting (header `task-budgets-2026-03-13`) that tells Claude how many tokens it has for an entire agentic loop. Here is why I'd rather not set one figure for everything.

Claude sees the budget and plans around it. When the allowance is clearly too small for the job, Claude Opus 5.6 and the other supported models can react in ways that resemble a refusal. Give 20,000 tokens to a coding task that takes several hours, and the model might decline to start, cut the scope drastically, or hand back a partial result early instead of beginning work it has no room to complete.

Those symptoms are easy to blame on something else. If an agent begins refusing unexpectedly or stopping too soon after a budget is introduced, increase the budget first. Debug the other parameters only after that.

What I suggest is measuring each agent. Run a representative set of its tasks with no `task_budget` in the request. For each task, sum `usage.output_tokens` over all the requests in the loop and add the tokens of the tool results our code appended along the way. That tells us how much work the loop really does, which is what the right budget depends on.

From those totals, use the 99th percentile of per-task spend as the opening value. Watch what changes in Claude's behavior once the budget is on, then tune it in either direction. The documentation agent and the refactoring agent will each get a number drawn from their own spread of task lengths.